**Briefing: Aleph in the Claude Marketplace**

Aleph is a plugin listed in the Claude Marketplace on claude.com. Its tagline is "Ask, analyze, act on FP&A data", where FP&A stands for financial planning and analysis. The plugin connects Claude to a user's live finance data.

*Where the data comes from.* The listing describes Aleph as a governed source of truth that Claude plugs into directly. By its account, the data is clean, structured and cross-system, and it is drawn from 200+ integrations. The kinds of systems it names are ERP (enterprise resource planning), CRM (customer relationship management), HRIS (human resources information system), spreadsheets and data warehouses, and it adds that there are more.

*What a user can do.* Four activities appear in the listing. A user can ask questions in plain language, build reports, run analysis, and power automations across tools. Attached to these is a claim about traceability: the listing says that every output can be traced back to the data it came from.

*Where it runs.* Aleph works in two places, Claude and Claude for Excel. The marketplace page offers an "Add to Claude" link, which opens in a new tab.

The integration count, the description of the data as governed and clean, and the traceability promise are all statements made in Aleph's own marketplace listing.